Making an agent on the Claude API respond faster has two sides: cutting the time from prompt to output, known as latency, and keeping the answers good. One method covers both by introducing latency-reduction techniques individually, one after another, and verifying that output quality does not fall below a threshold. The Claude Cookbook demonstrates this method on a sample agent in its runnable notebook titled "latency optimization on the Claude API".